Priya maintains a Model Context Protocol (MCP) server that gives a logistics team access to shipment lookups over HTTP. Her company's login service hands out access tokens that are plain strings with nothing readable inside, so her token-parsing code gets nowhere.

These are opaque tokens. In MCP authorization (protocol revision 2026-07-28), her server is an OAuth resource server: it validates access tokens and doesn't issue them. The authorization server is the service that authenticates users and issues the tokens.

Her first step is to check whether that authorization server offers its own SDK or validation API. If it has one, her MCP server should use it. She can also look for token introspection, defined in RFC 7662. An authorization server that supports introspection lists the endpoint in its metadata under the name `introspection_endpoint`.